**A pairing session: "Should we add a message thread?"**

Two engineers are looking at a coding agent that calls the Claude API through an SDK tool runner.

**Ines:** I want to try a message thread. After the first call we would send only the new messages instead of the whole history.

**Tomas:** Do we know that it's off now?

**Ines:** I searched the code for `thread` and found nothing.

**Tomas:** That only tells us that we didn't set it. Some SDK helpers and tool runners put the `thread` field in themselves. Capture a request as it leaves the process and look there.

**Ines:** It's absent. So I add it and start timing?

**Tomas:** One check first. Having the field in our request doesn't show that the Claude API accepted it. Look at the byte size of the conversation's second request and confirm from that.

**Ines:** Fine. For the test I planned to disable prompt caching in the threaded run, to see the thread alone.

**Tomas:** Keep it on. A thread caches nothing, and the model still reads the full conversation each time. What drops is time to first token as our client sees it, on every call but the first. It sits on top of caching, so we measure it on top of caching.

**Ines:** I can run it from my laptop. Our timer starts once the request body has gone out.

**Tomas:** Both of those would hide the effect. The thread takes away the upload of the conversation. The clock has to start before we send, and the test has to use the uplink that production uses.